The supplier email template in notify-templates, a skill of the StockPilot inventory-agent workshop, asks a supplier to confirm a purchase order (PO). The subject carries the PO number, quantity and SKU. The body restates the quantity and SKU, adds the product name and unit price, then gives a requested delivery date and an expedite note above the signature "StockPilot".

```
Subject: PO {{po_id}} — {{qty}} × {{sku}}

Hi {{supplier_name}},

Please confirm PO {{po_id}} for {{qty}} units of {{sku}} ({{product_name}}) at ${{unit_price}}/unit.
Requested delivery: {{requested_date}}. {{expedite_note}}

Thanks,
StockPilot
```